**Controlling how many spans the Claude API sends your backend**

The volume of API-side OpenTelemetry spans (beta, Claude API only) arriving at a Console telemetry destination follows the sampler in your own application. Drop more traces and the Claude API sends fewer spans. The same rule explains a gap: a request belonging to an unsampled trace has no server-side spans at all. The decision travels with the request itself, as the sampled bit of the `traceparent` header, which is off for any trace your sampler dropped.